**First two steps of the cowork-plugin-customizer MCP workflow**

The cowork-plugin-customizer skill in Anthropic's anthropics/knowledge-work-plugins repository lays out a workflow for finding and connecting MCP servers. Step one tells Claude to find a customization point in the plugin, meaning a value that carries the `~~` prefix, such as `~~Jira`. Step two tells Claude to check the findings of earlier phases and ask itself whether it has already learned which tool the user uses.